# Comparison: three kinds of `tools[]` entry in the Claude Messages API

Entries in the `tools` array of the Claude Messages API differ in how they are named and configured. A custom `Tool`, the web fetch tool and a toolset show three patterns.

| | Custom `Tool` | `WebFetchTool20250910` | Toolsets |
|---|---|---|---|
| `name` | Chosen by the developer | Fixed as `"web_fetch"` | Absent |
| What it declares | One tool | One tool | A tool family |
| Typical settings | `description`, `input_schema` | Domain lists, `max_uses`, `citations`, `url_sources` | `configs` |

**Custom tools rely on explanation.** According to Anthropic's reference, a `description` should be as detailed as possible, since the model performs better the more it knows about what the tool is and how to use it. The field is optional, and its natural language can back up key points of the input JSON schema.

**Web fetch is shaped by limits.** Its `type` is `"web_fetch_20250910"`. The `allowed_domains` and `blocked_domains` lists permit or block fetching by domain, and `max_uses`, at least 1, caps how often the tool is used in the API request. Citations start disabled. `url_sources` selects which sources contribute to the set of fetchable URLs, and leaving it out means every source.

**Toolsets work by subtraction.** `BrowserToolset20260801` and `ComputerToolset20260801` each occupy one nameless entry that declares the browser or computer family. The model receives the family's tool, minus any members disabled through `configs`, which are removed from its schema.

For the computer toolset, all members are on by default, including zoom. The entry holds only `type`, `configs` and `cache_control`. It has no `display_number` or `enable_zoom`, which are single-tool options, and zoom is controlled with `configs.zoom.enabled`.